The first credential added for a service from Claude Tag's **Claude's connectors** tab takes effect broadly. For Salesforce, as for other services, it is on in every workspace and every channel the moment it is saved. An admin who wants the Salesforce connector to have narrower reach should work out where the new connector applies before clicking **Connect**, since that click is what saves it.